Before shipping a chess-coaching app, its developer wants to know exactly what the model string in his settings points to. He has seen it written three ways and cannot tell whether any of them refers to a fixed version:

- Claude API: `claude-sonnet-5`
- Amazon Bedrock: `anthropic.claude-sonnet-5`
- Amazon Bedrock (bedrock-runtime): `global.anthropic.claude-sonnet-5`

All three are model IDs for Claude Sonnet 5, each on its own platform. For his deeper question, Claude Platform has the "Model IDs and versioning" page at https://platform.claude.com/docs/en/about-claude/models/model-ids-and-versions. It describes how model IDs work, together with how aliases and pinned snapshots of Claude models work, so he can read the naming rules in one place before deciding what to store in the app's configuration.

One more point bears on his choice: Claude Sonnet 5 is a legacy model, and Claude Sonnet 5.6 is the current Sonnet.